Market share and benchmarking against competitors are charted as chart_17 (Market Share Breakdown) and chart_18 (Competitive Benchmarking) in Task 4 of Anthropic's initiating-coverage skill, and that pair makes up the Competitive & Market group. Operating metrics appear in chart_13, the Operating Metrics Dashboard. In the required list of this equity-research plugin skill, chart_13 is the only entry under Scenario Analysis, while the Bull/Base/Bear comparison (chart_14) sits under Financial Performance.